Several senior administrators at a consulting group report on the same morning that their roles on the parent organization are gone. Renaud, who staffs the internal help desk, suspects one shared cause instead of several separate removals.

He can check the activity feed of the Claude Compliance API for the type `parent_organization_centralized_management_unenrolled`. It records that a parent organization was unenrolled from centralized management, and `parent_organization_id` names that parent. Its optional `members` array lists the members whose parent-organization roles were revoked at unenrollment.

```
GET /v1/compliance/activities?activity_types[]=parent_organization_centralized_management_unenrolled
```

If an event comes back, Renaud compares its `members` array with the people who filed tickets, and the `actor` field shows who or what performed the unenrollment. Since `members` is optional, any script that reads these events has to handle one that arrives without it.